**Q: I'm confused. If break-even between Claude's 5-minute and 1-hour prompt caches is near 3% of turns paused, how could they tie at 5% on Claude Sonnet 5?**

Pauses are not equally expensive. When a 5-minute entry expires, the next request writes the prefix (the cached part of the prompt) again, so the cost of a pause depends on how large that prefix is at that moment.

In Anthropic's triage measurement, the paused turns were chosen at random. In the 5% case on Claude Sonnet 5, they happened to fall on small prefixes, and the two settings tied at $0.69 versus $0.70 USD per session. On Claude Opus 5.5 they nearly tied. When estimating your own costs, track the context size at each pause as well as how often pauses occur.